Writing a setup checklist for a climbing gym's route-setting agent, a developer lists one folder for wall layouts and another for setter notes, and wonders whether to create both in advance. For Claude Managed Agents on a self-hosted environment, these folders are memory stores, and only their parent directory is made by hand, before the worker starts:

```bash
sudo mkdir -p /mnt/memory && sudo chown "$USER" /mnt/memory
```

The SDK worker, `EnvironmentWorker`, creates each store's own directory when a session starts and removes it when the session ends. If something already exists at that path, the worker refuses the work item, so pre-made folders would stop jobs from running. The host must be POSIX (Linux or macOS), and the worker must come from the Python, TypeScript or Go SDK, because the `ant` CLI worker does not mount stores.